When a Go application needs Claude's responses streamed while tools are being called, the beta tool runner in the Claude API's Go SDK has a variant for it. Two names change compared with the ordinary runner. The runner is constructed with `NewToolRunnerStreaming()` rather than `NewToolRunner`, and the iteration over it is done with `AllStreaming()` rather than `All()`.